The HubSpot Campaign Staging Reference is a file in the canva-creator skill of Anthropic's small-business plugin, kept in the GitHub repository anthropics/knowledge-work-plugins at `small-business/skills/canva-creator/reference/hubspot-staging.md`. It describes how Claude schedules social posts in HubSpot. Staging requires HubSpot Marketing Hub Professional or higher. Requests go to the base URL `https://api.hubapi.com` and authenticate with a Bearer token, which can come from OAuth 2.0 or be a private app token.